An online marketplace for secondhand instruments uses a Claude Fable 5.2 agent to purge expired listings. Until now, the only pause before a permanent deletion was the agent's own question to a moderator. The team is about to add Anthropic's "Finishing work" system prompt text, which starts:

```text
# Finishing work
Please avoid stopping while you still owe work the user asked for. Be persistent and do not stop unless needed.
```

With this text, Claude Fable 5.2 asks less often. The full prompt does say that it doesn't override confirmation on risky or destructive actions, but the application should keep a confirmation step of its own for anything risky or irreversible. Here, that means the marketplace's code holds each permanent deletion until a moderator approves it.

The text is also a starting point. The team is expected to adapt it to the use case, for example by describing the obstacles and deliberate blockers its agent meets.